Instead of a verdict such as "GREEN — sign it," a non-lawyer using Anthropic's employment-legal plugin is told to expect "here's what I found and here are the questions to ask before you sign." That research framing for attorney review is one of two changes for non-lawyers; the other is a pause ahead of legally consequential steps. No feature is withheld, so research, review, drafting and tracking all work. Claude states this a single time, as instructed by the cold-start-interview skill in the claude-for-legal repository, and does not repeat it on each output.